**`<question>` and `<result>` tags in the Claude Cookbook agentic search prompt**

The June 25, 2026 Claude Cookbook harness for the Messages API places each benchmark question inside `<question>` tags and asks Claude for its final answer inside `<result>` tags, which lets the grader extract the answer cleanly. Planning is unrestricted in length, and many searches are allowed. After the question, the prompt reads:

```text
First plan out your response. This part can be as long as needed. You may need to run many searches, this is totally fine.

Then provide a short and concise answer in <result> tags. For questions expecting multiple answers, separate them with commas.
```